**Specification: an internal status page for Claude Managed Agents**

*Purpose.* One page shows what our agents are doing and which limits they operate under. Claude Managed Agents is Anthropic's managed harness for autonomous agents, launched in beta under the `managed-agents-2026-04-01` header.

*Panel 1: sessions.* Users choose a status and see matching sessions. Status became a session filter in the May 6, 2026 release, which added filtering and sorting options.

*Panel 2: events.* Users choose an event type and a time range. The same release let events be filtered by type and by creation time. Status applies to sessions, and the other two filters apply to events.

*Panel 3: notifications.* This panel is fed by webhooks, supported for Managed Agents from May 6, 2026. Event types included session lifecycle events and vault lifecycle events, so the receiver must handle both families. A vault holds credentials that agents authenticate with. From that date, vault credentials of type `mcp_oauth` supported background refresh, and the panel labels those credentials accordingly.

*Panel 4: limits.* An administrator's job populates this panel through the Rate Limits API. Released on April 24, 2026, it let administrators query in code the rate limits configured for the organization and for its workspaces. The panel lists configured limits at both levels.

*Planned growth.* We intend to adopt multiagent orchestration and Outcomes. Both entered beta on May 6, 2026 under the standard `managed-agents-2026-04-01` header, the one that Managed Agents endpoints already required, so our client's header configuration stays as it is.